Four to six key terms, pulled from a social studies lesson's own source material, make up the word bank in a differentiated lesson. Those terms are treated as the primary gate to the lesson's sources and tasks, so vocabulary is listed among the prerequisites under rule R3, even though rule R8 also requires it as a UDL default across all tiers. The instruction appears in `references/social_studies.md` of the `k12-lesson-differentiation` skill.